**What comes in the InHeat Control plugin?**

The InHeat Control plugin for Claude, listed on the Claude marketplace, has three parts. First is a connector named Inheat Control, which links to ai.inheat.hu. Second is a skill called "control", a set of instructions on answering questions about InHeat projects, buildings, apartments, controllers, heating zones and meters through the connector, and on connecting it. Third is a command, `/project-health`, which gives a weekly health report for one InHeat project. Together they let you ask about what you manage in InHeat Admin. The plugin as a whole is read-only and is meant for InHeat customers in the European Union.